**`platform_organization_created`**

`platform_organization_created` is an activity type returned by the Claude Compliance API endpoint `GET /v1/compliance/activities`. It records a specific action: an owner of the organization created a Claude Console organization under the same parent organization. The value can be given to the `activity_types[]` query parameter to list only these creations:

```
GET /v1/compliance/activities?activity_types[]=platform_organization_created
```